**How to prepare a public Slack channel for Claude before adding it**

This procedure uses a beta feature of Claude Tag that Anthropic announced in the Claude changelog on Oct 20, 2026. It lets an admin do the setup for a public Slack channel first and have Claude join later.

1. Open Claude Tag's admin settings.
2. Search for the public channel. Any public channel can be found, including one that Claude has not yet joined.
3. Set Claude up for that channel.
4. Have someone add Claude to the channel in Slack. The settings apply once that happens.

As an example, suppose an admin knows that a team will begin working with Claude in its public project channel next week. The admin finds the channel in Claude Tag's admin settings today and completes the setup. When a team member adds Claude in Slack the following week, the settings that the admin chose apply.

The same changelog entry includes a note for admins of large organizations. On the admin pages, edits to plugins, skills and bundles also work while the channel list is still loading. An admin in a large organization who has come to edit a plugin, a skill or a bundle does not need to wait for the list of channels to finish appearing before making the edit.